**Q: Our documents have outgrown Claude Haiku 4.5's window. Does Haiku 5.5 fix that, and what else changes?**

Yes, Claude Haiku 5.5 raises the context window from 200K to 1M tokens. The other differences:

| | Claude Haiku 4.5 | Claude Haiku 5.5 |
| :-- | :-- | :-- |
| Context | 200K | 1M |
| Max output | 64K | 128K |
| Input / output per MTok | $1 / $5 | From $0.10 / $0.50 |
| Thinking | Extended | Adaptive |
| Default effort | Not supported | `medium` |
| Reliable knowledge cutoff | Feb 2025 | Jun 2026 |

Note the word "from" in the Claude Haiku 5.5 price: $0.10 / $0.50 is a starting rate. The thinking mode also changes, from manual `budget_tokens` on Claude Haiku 4.5 to adaptive thinking steered by effort.